**Briefing: local checks and CI safeguards in claude-agent-sdk-python**

Contributors to the anthropics/claude-agent-sdk-python repository meet two kinds of checking, both described in its CLAUDE.md.

**On a developer's machine.** Ruff handles lint and style, mypy handles types, and pytest runs the tests. The `--fix` form of the ruff command repairs issues automatically, and naming a file such as `tests/test_client.py` limits pytest to that file.

```bash
python -m ruff check src/ tests/ scripts/ --fix
python -m ruff format src/ tests/ scripts/
python -m mypy src/ scripts/
python -m pytest tests/
python -m pytest tests/test_client.py
```

**In GitHub Actions: the `test-e2e` job.** This job in `test.yml` runs on Linux, macOS and Windows. Linux uses `ubuntu-24.04-firewall`, the GitHub-hosted runner that filters outbound traffic. No equivalent runner is offered for the other two systems, which makes the job a listed exception to the repository's firewall-runner rule. There, `.github/scripts/run-e2e-firewalled-macos.sh` and `.github/scripts/run-e2e-firewalled-windows.ps1` run the tests as a separate non-administrator user whom the OS firewall restricts to the Claude API.

**In GitHub Actions: the hardening workflow.** `.github/workflows/workflow-hardening.yml` checks the workflows themselves. It fails when a job that runs the Claude Code action or mentions `ANTHROPIC_FEDERATION_RULE_ID` breaks the firewall-runner rule or the rule requiring `--permission-mode auto`. It also fails when the network allow list is missing, empty, not `mode: enforce`, or names a host with `*`. Jobs that call Claude by another route escape its view, so new workflows are checked by hand as well.